**Does `case message when Anthropic::MessageParam` still work in Ruby v2?**

*I learned that `is_a?` broke for Claude messages, so I assume every type check did and I need to list the classes by hand.*

Your `when Anthropic::MessageParam` branch still matches, and so does `grep`. The check that changed is `is_a?`. In Ruby SDK v2 (API version `2026-10-21`), `Anthropic::MessageParam` is a union of `UserMessageParam`, `AssistantMessageParam`, and `SystemMessageParam`, and `message.is_a?(Anthropic::MessageParam)` returns `false`. A filter built on it needs this rewrite:

```ruby
# Before
typed = messages.select { _1.is_a?(Anthropic::MessageParam) }

# After
typed = messages.grep(Anthropic::MessageParam)
```

Search for `is_a?` calls that name the union, and leave the `when` branches as they are.